A graduate student in ecology pays for his own Claude subscription and did his thesis statistics with it. A friend at a company sends him the business terms she works under, and he assumes that they describe his account too.

They don't, because the terms for Claude Science depend on the plan. On Pro and Max plans three things apply: Anthropic's Consumer Terms of Service, the Anthropic Privacy Policy, and the user's own Claude privacy settings in the Settings panel. The Commercial Terms of Service that his friend sent are the ones for Team and Enterprise plans. To see what governs his Claude Science work, he reads the terms at anthropic.com/legal/consumer-terms and the policy at anthropic.com/legal/privacy, then opens the Settings panel to check his privacy settings.